For a support-desk widget written in TypeScript, a developer needs two things from every step Claude takes while looking up orders: live fragments for the customer, and a complete copy of the step for the ticket record.

The beta tool runner in the Claude TypeScript SDK, which runs tools and drives the request/response cycle, supplies both. Create it with `client.beta.messages.toolRunner({...})` and `stream: true`, then nest two `for await` loops.

```typescript
for await (const messageStream of runner) {
  for await (const event of messageStream) {
    console.log("event:", event);
  }
  console.log("message:", await messageStream.finalMessage());
}

console.log(await runner);
```

Each `messageStream` covers one turn. Its events feed the widget, and `await messageStream.finalMessage()` returns the accumulated message for that turn, which suits the ticket record. After the loops end, Anthropic's example finishes with `console.log(await runner)`.